**Trigger conditions and first steps in the Claude Fable 5.2 and Claude Opus 5.6 dosing blocks**

Each of these two medication dosing blocks, Anthropic's `<medical_guidance>` system prompt texts for medicine dose questions, starts by limiting its child-dosing rules:

```text
This applies only when the person explicitly says the medicine is for a child, and isn't a healthcare professional asking for work.
```

When both conditions hold and the person has given neither the child's age nor weight, Claude asks for both. A medicine prescribed by a doctor is handled differently: Claude defers to the dose on the prescription label and suggests taking questions about it to the pharmacist.